**How to prepare a Claude Code launch: six checks before sending**

An admin who is about to announce Claude Code, Anthropic's AI coding agent, to an engineering organization should finish these preparations first. They come from the pre-send checklist in the Claude Code communications kit in the Claude Help Center.

1. **Create a `#claude-code` channel and link it in the message.** Questions then have one place to land.
2. **Test Claude Desktop sign-in on at least one machine in the company's environment.** If the announcement also offers the terminal install command, test that as well. This catches proxy and firewall issues before 200 people hit them.
3. **Have a security or data-handling link ready.** The Data Usage page works, and so does an internal equivalent. Expect "Where does my code go?" to be the first reply.
4. **Choose one concrete first task.** It should be a real bug or file in the company's own codebase. Generic examples don't convert, whereas "fix the flaky test in `auth_test.go`" does.
5. **Name an owner for the channel for the first 48 hours.** Launch-day questions that go unanswered kill momentum.
6. **Line up a C-suite sponsor to send or co-sign the announcement.** A CTO, CIO or SVP Engineering fits the role. Launches sent by an executive consistently see higher first-week adoption than those sent by an admin.

Several of these checks supply content for the announcement itself. The channel and the data-handling page become links in the message, the owner's name goes in the line about where to bring questions, and the chosen task takes the place of the sample prompt.